A Bash command or agent that is running in Claude Code can be moved to the background with `Ctrl+B`, or with two presses of `Ctrl+B` under tmux. To see which shells and subagents are running afterward, enter `/tasks`. A different list, Claude's own to-do checklist, appears in the status area and is toggled with `Ctrl+T`. The two views are distinct, and toggling the checklist does not open the list of background tasks.